# Share events in the Zoom Meeting SDK for Windows

An application that captures screen shares has to learn when a share begins and ends. In the Zoom Meeting SDK for Windows, it does this with a share controller event listener: a class derived from `ZOOMSDK::IMeetingShareCtrlEvent` that includes the header `meeting_service_components/meeting_sharing_interface.h`. The partner-built Zoom plugin in Anthropic's knowledge-work-plugins repository names its version `MeetingShareCtrlEventListener`.

The class is built around two optional callbacks supplied at construction. Both default to `nullptr`, so a listener can be created with neither.

```cpp
class MeetingShareCtrlEventListener : public ZOOMSDK::IMeetingShareCtrlEvent {
public:
    using ShareStartedCallback = std::function<void(unsigned int)>;
    using ShareStoppedCallback = std::function<void()>;

    MeetingShareCtrlEventListener(
        ShareStartedCallback onStarted = nullptr,
        ShareStoppedCallback onStopped = nullptr
    );
    // overrides follow
};
```

The started callback takes the sharing user's ID, while the stopped callback takes no arguments.

Six interface methods are overridden:

- `onSharingStatus(SharingStatus status, unsigned int userId)`
- `onLockShareStatus(bool bLocked)`
- `onShareContentNotification(ShareInfo* shareInfo)`
- `onMultiShareSwitchToSingleShareNeedConfirm(IShareSwitchMultiToSingleConfirmHandler* handler)`
- `onShareSettingTypeChangedNotification(ShareSettingType type)`
- `onSharedVideoEnded()`

Only the first of these invokes the stored callbacks. When the status is `Sharing_Other_Share_Begin`, meaning another participant started sharing, it passes `userId` to the started callback. When the status is `Sharing_Other_Share_End`, it runs the stopped callback. Each callback is called only if it was set.

Five other statuses produce a log line and nothing more: `Sharing_Self_Send_Begin`, `Sharing_Self_Send_End`, `Sharing_View_Other_Sharing`, `Sharing_Pause` and `Sharing_Resume`. As a result, the local user's own sharing and a pause in a share trigger neither callback in this example.